# Self-test: changing effort, model or prompt on the Claude API

**1. Anthropic's first automated cost search on tau2-bench retail, run on earlier models, tried prompt edits, lower effort and a lower model tier. Which produced the savings?**
Lower effort and the move down a tier. The prompt edits gave no durable gain. Separately, the cache breakpoints from Claude Code's `/claude-api cost-optimize` command lowered cost per task, and the pass rate slipped by less than identical runs differed.

**2. What exposed the prompt edits?**
A held-out split: tasks that a `/claude-api hillclimb` search never reads, on which adoption is judged. Confirmation there catches a change that fits only the tasks the search saw.

**3. A colleague says switching a long coding agent from `high` to `low` effort is a free saving. Correct them.**
It is a tradeoff. In Anthropic's tests on long coding tasks, `low` cost about two thirds less than `high` and `medium` about 30% to 52% less, and responses were faster. Scores dropped by as much as 34 points depending on task and model. One research agent lost 3.3 points.

**4. Can a team adopt a newer Claude model without testing it?**
It should test first. The best cases were up to 40% less on typical workloads and up to 87% less per solved task on a coding benchmark, yet two upgrades cost more in some tests.

**5. What happened to quality and speed on those upgrades?**
Latency was neutral. SWE-bench Pro and Terminal-Bench 3 showed no loss, and most upgrades gained. The exception was Claude Fable 5.2, which scored lower on one research benchmark.